`SKILL.md` has one format in Claude Managed Agents (beta), whichever route a skill you write takes to the agent. A custom skill is a directory with `SKILL.md` and any supporting files that you upload to your workspace. A repository skill is a directory under `.claude/skills` at the root of a GitHub repository mounted on the session. The file inside both is written the same way, and the same Agent Skills authoring guidance applies.